**`rbacGroups.members.remove` in the Anthropic TypeScript SDK**

`client.beta.organization.rbacGroups.members.remove(userID, { ...params })` is a beta method that takes a user out of an RBAC (role-based access control) group. It issues DELETE /v1/organizations/rbac_groups/{rbac_group_id}/members/{user_id} and returns a `BetaDeletedRBACGroupMember`. Watch the first argument: it is the user's ID. The sibling methods `members.list` and `members.add` differ here, because their positional argument is the group's ID.

```ts
// Positional argument: the user ID
await client.beta.organization.rbacGroups.members.remove(userID, { ...params });

// Positional argument: the group ID
await client.beta.organization.rbacGroups.members.add(rbacGroupID, { ...params });
```